The Security posture results endpoint in Anthropic's Compliance API is the place to get current results for an organization's security controls. Activity Feed events are a weaker basis for that, since they log attestation changes and leave some unrecorded. One caution applies when the two are used together: the endpoint can omit a control that an `org_security_control_attestation_updated` activity names in its `control` field.